# How to prepare and provision a skill for a Claude Team or Enterprise organization

Provisioning a skill means that an organization owner adds it once through organization settings and every user receives it in **Customize > Skills**. Organization-wide skill management is available on Claude Team and Enterprise plans. Because a provisioned skill reaches all users immediately, the preparation happens before the upload.

1. **Check the prerequisites.** In **Organization settings > Plugins & skills**, open the "Policy" tab and confirm that **Cloud code execution and file creation** and **Skills** are both toggled on. Skills need code execution to function.
2. **Choose a name that explains the skill.** Users should grasp its purpose at a glance when they scan their skills list. "Weekly status report formatter" does that job, and "helper-v2" doesn't.
3. **Write an accurate description.** The description helps Claude determine when to use the skill automatically, so it should be clear and should match what the skill really does.
4. **Try the skill yourself.** Upload it to your own account and test it there, verifying that it works as expected before anyone else gets it.
5. **Provision it.** In **Organization settings > Plugins & skills**, click "Add" in the upper right corner and choose "Upload a skill" or "Create a skill." An upload is a .zip file that must include a SKILL.md file. Creating a skill asks for its name and description, followed by a click on "Create."

Only owners can add or remove organization-wide skills. Users can't delete a provisioned skill, but they can toggle it off for their own use.